A mobile developer sabotages one of his own tests to check that the build catches it, and the pull request passes anyway. He wants to know how that is possible.

One explanation appears in INC-2005, a fictional incident thread that ships as a test fixture in the On-Call Kit (GitHub repository anthropics/oncall-kit). In that invented scenario, Jordan Lee reports a green pull request in which a deliberately broken test never ran. Priya Shah checks the executed-test count, the number of tests that actually ran, and finds that it fell 9% three days earlier while pipelines stayed green throughout.

The cause was a change on 05-23 to the skip filter, the rule for which tests are skipped, which over-matched and excluded tests it should not have. Reverting the change brought the count back. The developer can follow the same path: compare executed counts over time, then review recent skip-filter changes.